Some `agent.tool_execution` spans from Claude for PowerPoint reach a custom OpenTelemetry collector without `tool.accept_decision`, the attribute that records whether approval was required. One cause is that the call came from a slide worker, used when Claude builds several slides at once under a Claude account sign-in. Workers do not ask the user to approve their calls. One decision applies to all of their edits, and it is found one level up, on the parent span. That parent, shared by each worker call the add-in ran or refused, is the span of the `delegate_slides` call.